A fleet-tracking vendor generates its tool definitions from an internal API catalogue, and they come out as plain JSON Schema. The lead developer believes that the SDK's automatic loop would force a rewrite into a validation library, and plans to code the loop by hand.

No rewrite is needed. The Claude API's SDK tool runner (beta), which calls the API, executes tool functions and returns results to Claude, does not require Zod or Pydantic:

- TypeScript: `betaTool()` accepts raw JSON Schema.
- Python: `@beta_tool` accepts raw JSON Schema.
- The other SDKs with a runner (Java, Go, Ruby, PHP and C#) use plain structs, maps or classes.

The generated schemas are therefore no reason to skip the runner, which is the default for custom-tool agents on the Messages API unless the agent needs human approval, custom logging, conditional execution or async tools.